Lucía designs the chat panel for a museum's cataloging tool, where several agents post updates. Worried that an odd sender label could break her layout with invisible characters or extreme length, she started writing her own cleanup function.

For messages from other Claude Code agents, the TypeScript Agent SDK already supplies a cleaned label: `name` on the `peer` origin, available in Claude Code v2.1.205 or later. It is the sender's display name after Claude Code normalizes it. Claude Code strips Unicode control, format, surrogate, and line or paragraph separator code points, then trims the result and caps it at 64 code points with an ellipsis.

The limit counts code points, which is the unit Lucía should plan her header around. Because `name` is optional in the `SDKMessageOrigin` type, the panel also needs something to display when it is missing.